To record a professor, a syllabus path, a cold-call style or an exam format (closed or open book; essay, MBE or mixed) alongside a class name, Anthropic's law-student plugin uses the group called current classes. Personal details go elsewhere: school, name, bar jurisdiction, enrolled clinics or journals, and year (1L/2L/3L/LLM) sit in the student profile group. Both groups appear in the map that `/law-student:customize`, a skill in the claude-for-legal repository, displays.